# Decision Guide: Is Computer Use Available for Your Project, and Which Privacy Description Applies?

Computer use is the Claude feature to consider when a task calls for operating a computer as people do. It lets a developer direct Claude to interpret screen content, move a cursor, click, and input text. The questions below settle whether it fits.

**1. Are you a commercial customer using the Anthropic API?**
If so, the feature is open to you. If not, it is out of reach for now, because computer use is currently offered only to commercial customers on the Anthropic API.

**2. Do you have a developer to do the work?**
Computer use has to be built and enabled by a developer, so plan for development time.

**3. Is a beta feature acceptable?**
Anthropic includes computer use in its new Claude models with beta status.

**4. Which kind of product are you reading about?**
The Anthropic Privacy Center describes the personal data that computer use processes in the context of commercial products, such as Claude for Work and the Anthropic API. Consumer products are covered separately. That group includes Claude Free, Pro and Max, and it also includes Claude Code when accounts on those plans use it.

**5. What is the position on model training?**
For commercial products, Anthropic does not train its models on your Inputs (what you submit) or Outputs (what Claude returns). There are two exceptions: you explicitly report materials to Anthropic, or you have otherwise opted in to training, for example through the Development Partner Program.